`messages`, the conversation array in a Claude API request, has a rule for its first entry: the role must be `user`. If the array opens with an `assistant` message, the API rejects the request with a 400 `invalid_request_error`. An empty array also draws a 400. A valid opening message has this role:

```json
{"role": "user"}
```

Resending an unchanged request fails again, so the array itself has to be corrected.